**Q: Okay, say I've added Taplio to Claude and I'm staring at an empty chat box. What would I even type? Are there special commands to learn?**

Taplio says to ask in plain language, and its listing on the Claude marketplace offers three sample requests for managing LinkedIn:

- "Turn my newsletter into a post and queue it for tomorrow morning."
- "Find three hooks that are working in my niche and draft each one."
- "How did my posts do this month, and what should I do next?"

The first covers drafting and scheduling, the second research and drafting, and the third analytics. For the newsletter request, keep in mind Taplio's statement that nothing reaches LinkedIn until you grant Claude permission to schedule or publish.